**`type` and `message` in a batch error object**

In an errored Claude API Message Batch result, the nested error object has two fields with different jobs. `type` gives the broad category of the error, such as `rate_limit_error`. `message` is a human-readable explanation, such as the default "Rate limited". The wording of `message` can change, so code should not match on it.